**Q: I'm new to the Anthropic Terraform provider. Is there a way to get a list of the Slack channels where Claude Tag is set up, and what do I get back?**

Yes. The `anthropics/anthropic` provider, which is in public beta, has a data source named `anthropic_beta_claude_tag_slack_channels`. It lists the Claude Tag channels of one Slack workspace.

```hcl
data "anthropic_beta_claude_tag_slack_channels" "all" {
  slack_workspace_id = "T0123ABCD"
}
```

The channels come back in `items`, a read-only list. Each item has six attributes: `id` (the channel's identifier), `created_at`, `updated_at`, `settings`, `slack` and `sources`. The `slack` attribute holds Slack's own identifiers for the channel, and `sources` tells you, for each setting, which settings level its value in `settings` comes from.